An architecture firm's drawing-review agent asks an in-house service whether each operation is permitted. Its developer likes clean configuration and wants to swap every old permission name for its replacement in one commit, but management insists that the upgrade stay reversible.

For self-hosted Claude Managed Agents 0.20.0, with your own authorization service (policy engine) in place of the built-in roles, add names instead of swapping them. Before upgrading the servers:

- Search the documentation in the new release's archive for `authorizer@v1` to find the table of action names.
- Add the new names to your rules and grants.
- Keep the old names for as long as you might roll back, because the old release still uses them.
- If the service or its proxy checks the `X-Cma-Extension-Interface` header, have it accept both versions.

The cleanup commit can wait until a rollback is off the table.